**Q: I'm new to multi-agent setups. What happens in Part 2 of Ship Your First Managed Agent when three alerts are open at once?**

One agent can work one page (an on-call alert), so three pages at once need a team. In Part 2 of this Anthropic workshop you prompt Claude Code with `give it a team of investigators`. It adds a second agent, the investigator, and puts it on the roster of the commander, the agent running the incident. You then start a new session and say "Three pages are open. Run the incident." The commander opens one thread per page, each with an investigator at work. When the investigators report back, the commander compares their root causes.